Before each release, a language-learning startup runs the same quality check on six hundred lesson files. Its developer wonders which Claude Platform setup fits, and how to stop the bill from running away.

Dynamic workflows in Claude Managed Agents (beta) fit. They suit every agent that uses other agents and any job with many pieces: reviewing hundreds of documents, cross-checking many sources, or repeating one step across many items. The agent writes a program that runs many agents in phases, and the server executes it in the background. The setting is `multiagent: {"type": "multiagent_20261001", "workflows": {"type": "enabled"}}`, a type Amazon Bedrock doesn't take.

Every agent in a run uses tokens, so the session needs a budget. In the Python SDK the amount is in cents, so `"500"` is $5:

```python
session = client.beta.sessions.create(
    agent=checker.id, environment_id=env.id,
    budget={"type": "limit", "max_list_cost": {"amount": "500", "currency": "USD"}},
)
```